**Decision guide: does the Auth0 plugin for Claude match the task?**

A developer weighing the Auth0 plugin, found in the Claude plugin marketplace at claude.com/marketplace/plugins/auth0, can compare the job at hand with what the plugin's listing claims. The questions below pair common situations with those claims.

**Does the app need authentication added?** Authentication means verifying a user's identity. According to the listing, the plugin adds it to any app with Auth0, and quickstarts are among the essential Auth0 skills that it includes.

**Is it unclear which Auth0 integration fits the codebase?** The listing says that the plugin detects the app's framework and then scaffolds, or sets up the initial code for, the right integration with an Auth0 SDK (software development kit).

**Is the app currently using a different provider?** Migration from other providers is one of the three skill areas that the plugin's description names.

**Should signing in take more than one proof of identity?** That approach is called Multi-Factor Authentication (MFA), and the description names it alongside quickstarts and migration.

**Does the work involve the everyday sign-in flow?** By the listing's account, the plugin walks developers through login and logout, through sessions (the state that keeps a user signed in), and through protected routes (parts of an app restricted to signed-in users). It does so with current Auth0 SDK patterns, the listing says.

A yes to any of these five questions means that the task falls within the scope that the Auth0 plugin's marketplace listing describes.